Multistep workflows and conditional logic both benefit from programmatic tool calling, where Claude calls your tools from code in a code execution container on the Claude API. The code can call tools one after another or in a loop, and Claude is not sampled (asked to generate output) between those calls, which saves tokens and latency. The same code can also inspect an intermediate tool result and decide what to do next.